**Q: Old function results pile up over my multi-request sessions with Claude. Which setting deals with that, and can I stack it with summarization?**

Look at `context_management`, an optional body parameter in the beta Claude API. It controls how Claude manages context across multiple requests, such as whether to clear function results. The beta `POST /v1/messages/count_tokens` endpoint accepts it too.

You can't stack it with summarization in the same request. The `compaction` parameter, which on `POST /v1/messages` summarizes the conversation in `messages` into a single `compaction` block, cannot be combined with `context_management`. Choose one of the two parameters for any given request body.